**I'm new to the claude-for-legal product-legal plugin and about to open my first matter. What will it ask me, so I can have the information ready?**

Running `/product-legal:matter-workspace new <slug>` starts an intake interview covering seven items. It asks for the client, meaning the party you represent, or the internal business unit if you are in-house, and for the counterparty, which may be more than one. It then collects the matter type and the confidentiality level. Key facts come in 2–5 sentences on what the matter is about, who the stakeholders are and what's at stake. You also give any matter-specific overrides to the practice playbook, for example "client requires 24-month LoL cap not 12", and the slugs (short names) of related matters.